A design team does most of its coordination in Slack and would like an AI agent to join those conversations where everyone can work with it together. Their manager asks what Anthropic offers for that. Claude Tag is Anthropic's shared workspace agent. It lets human teams collaborate with agents in shared workspaces like Slack by tagging in Claude. Anthropic Deputy CISO Jason Clinton, who called it new in his CISO guide to agentic AI, also explains where it sits for security purposes. He lists Claude Tag as an example of a system service account, a self-contained, single-purpose, least-privilege identity with no human identity attached. That distinguishes it from tools an employee runs under their own credentials.